**Runbook: Tuning a Claude Support Chatbot for Speed, in Order**

Use this sequence when setting up a customer support chatbot on the Claude API and deciding how far to push for quick replies. Model selection for support is a trade-off among cost, accuracy and response time.

**Stage 1: Begin on Claude Opus 5.6.** It is the recommended starting model for balancing all three factors. It also fits the hardest support work, where a long, multistep conversation requires deep reasoning. If replies arrive quickly enough, stop here.

**Stage 2: Lower the effort level.** Effort is a setting whose lower levels produce faster replies. Reducing it is the first adjustment to make, ahead of changing models.

**Stage 3: Try Claude Haiku 5.5.** Move to this stage if replies remain too slow because of retrieval-augmented generation (RAG, where retrieved information is added to Claude's context), tool use such as a quote generation API, or long prompts. Claude Haiku 5.5 is fastest at `low` effort, a level that suits chat and short tool tasks.

**Check after each stage.** Two business metrics show how a change reaches customers:

- Average handle time (AHT) is the average time the chatbot takes to resolve an inquiry, which covers the whole resolution and not a single reply. It varies widely with issue complexity, so the general goal is a figure lower than human agents achieve.
- The customer satisfaction (CSAT) score, usually collected through surveys after the interaction, should be 4 out of 5 or higher.